# Profile: Where the Claude Fable and Claude Mythos Models Stand

The numbered Fable and Mythos models move through the lifecycle in pairs. Each pair is Active, has no deprecation date, and shares one tentative retirement date, stated as the earliest day retirement could happen.

| Pair | Status | Retirement not sooner than |
| :--- | :--- | :--- |
| `claude-fable-5`, `claude-mythos-5` | Active | June 9, 2027 |
| `claude-fable-5-1`, `claude-mythos-5-1` | Active | September 1, 2027 |
| `claude-fable-5-2`, `claude-mythos-5-2` | Active | November 9, 2027 |

The first pair has the earliest dates among the four IDs that end in a plain 5. The Active `claude-sonnet-5` follows three weeks later, not sooner than June 30, 2027, and the Active `claude-opus-5` comes after that, not sooner than July 24, 2027.

One model with the Mythos name sits outside the pattern. `claude-mythos-preview` was deprecated on June 9, 2026. In Anthropic's lifecycle vocabulary, a deprecated model continues to function but has lost its recommendation, and Anthropic warns that such models are likely to be less reliable than active ones. Deprecation normally comes with a recommended replacement and an assigned retirement date. For `claude-mythos-preview`, that date is still listed as to be announced.

The repeated "June 9" invites a mix-up. June 9, 2026 is the day `claude-mythos-preview` was deprecated. June 9, 2027 is the earliest tentative retirement for `claude-mythos-5` and `claude-fable-5`, two different models that remain fully supported.

All of these dates apply to Anthropic-operated platforms, such as the Claude API. Partner-operated platforms set their own retirement schedules.